"Not sooner than June 9, 2027" is a retirement commitment that sets an earliest date, not a fixed shutdown day. It applies to a model that was released on June 9, 2026 and that remains Active for verified organizations only. Teams that want to move ahead of any retirement can follow Anthropic's migration guide to Claude Mythos 5.2, the current Mythos model. The older model that this schedule describes is Claude Mythos 5.